A `404` from the Admin API `desktop_config` endpoint can point to the organization that owns the key. The endpoint returns it when the Admin API key was created in an organization other than the one for your Claude Desktop deployment. To get a suitable key, the Primary Owner signs in at claude.ai, switches to the deployment's organization, and creates it under **Organization settings > API**. The same status also covers a missing `x-api-key` header, a malformed key, and a read made before any configuration is saved.